**Telling Claude whether an MCP tool reads, adds, edits or deletes**

Claude decides when to ask a person for confirmation based on what it knows about a tool's effect, so each MCP tool should declare whether it changes data. A tool that only looks things up, one that adds new records and one that edits or deletes existing records each get different values. In the MCP Python SDK, these values are annotations passed to `@mcp.tool()`. When a tool is marked as not read-only, Claude may request a confirmation for every call.

```python
ToolAnnotations(read_only_hint=True)                           # only reads
ToolAnnotations(read_only_hint=False, destructive_hint=False)  # only adds
ToolAnnotations(read_only_hint=False, destructive_hint=True)   # edits or deletes
```